**Is there a Claude plugin for asking questions about the Quran, and who is behind it?**

Yes. Quran.ai is a plugin listed in the Claude marketplace. Its listing presents quran.ai as "the official quran.com AI study companion from Quran Foundation (quran.org)", which names both the website that it accompanies, quran.com, and the organization that it comes from, Quran Foundation. The scope given in the listing is broad: it tells users to turn to quran.ai "for any question about the Quran". The word "official" is the listing's own description of the tool.